Environments on Claude Models on Google Cloud (Anthropic managed) can be either archived or deleted, and each action has its own IAM permission. `POST /v1/environments/{environment_id}/archive` needs `environments.archive`, while `DELETE /v1/environments/{environment_id}` needs `environments.delete`. Setting one up with `POST /v1/environments` takes `environments.create`, and editing it with `POST /v1/environments/{environment_id}` takes `environments.update`. All four come with `roles/claude.user` or `roles/claude.admin` and are missing from `roles/claude.viewer`, which is limited to `environments.get` and to `environments.list` for `GET /v1/environments`.